"Upgrading from research preview" is the procedure to read first if your Claude Enterprise organization already has a research preview MCP tunnel in claude.ai and you plan a Docker Compose setup. To find out whether it applies, open the tunnel's page and look for any one of three signs: a **Beta** badge, a **Beta token**, or the absence of a **Connect tokens** section. A single sign marks the tunnel as a research preview tunnel.